The `notifications` filter of `subscriptions/listen`, the stream-opening request in the Model Context Protocol (MCP) specification version 2026-07-28, has four fields:

- `toolsListChanged` (`boolean`) requests `notifications/tools/list_changed`.
- `promptsListChanged` (`boolean`) requests `notifications/prompts/list_changed`.
- `resourcesListChanged` (`boolean`) requests `notifications/resources/list_changed`.
- `resourceSubscriptions` (`string[]`) lists resource URIs for which the client receives `notifications/resources/updated`.

Every field is optional. Leaving one out is equivalent to not subscribing to that notification type.